Asked to write a short guide for colleagues, Amara, a trainer at a university department, wants the exact list of what Claude can call once staff link their Microsoft files, mail, calendar and chats. A general description won't do, since her guide needs the real identifiers.

The Microsoft 365 plugin on the Claude marketplace, which gives access to SharePoint, OneDrive, Outlook and Teams, lists seven tools:

```
sharepoint_search
sharepoint_folder_search
outlook_email_search
outlook_calendar_search
find_meeting_availability
chat_message_search
read_resource
```

Five of the seven names end in `_search`. Two of those carry the SharePoint prefix (`sharepoint_search` and `sharepoint_folder_search`), two carry the Outlook prefix (`outlook_email_search` and `outlook_calendar_search`), and the fifth is `chat_message_search`. The remaining two are `find_meeting_availability` and `read_resource`. Amara can copy these names from the Tools list at claude.com/marketplace/plugins/microsoft-365 into her guide.